**All our model traffic goes to our own provider, so I planned to block `api.anthropic.com` after people sign in. Does Claude Desktop need it with the Enterprise Admin Console?**

Yes, keep it open. In an Enterprise Admin Console deployment, devices need to reach `api.anthropic.com` at every launch and while Claude Desktop runs, so allowing it only during sign-in isn't enough. Usage analytics reports go to this host too. You're right that prompts, responses, and files go to your inference provider, but that doesn't remove the requirement. The host is needed in addition to those on the Firewall rules list, so allow both, along with the hosts that sign-in uses.